On her laptop, the script that gives a museum audio-guide agent lasting notes about each exhibit runs cleanly. On the build server, whose image was assembled long ago, the same Python code stops at its first call because the client has no `memory_stores` under `beta`:

```python
store = client.beta.memory_stores.create(
    name="Exhibit Notes",
    description="Facts and visitor questions for each exhibit.",
)
```

The call itself is correct. It creates a Claude Managed Agents memory store, a workspace-scoped collection of small text documents that persists across sessions and is in public beta. When `client.beta.memory_stores` is missing from the Claude SDK client, the remedy is to upgrade to the latest SDK release, so the build image needs the newer version. After the upgrade, the SDK adds the `agent-memory-2026-07-22` beta header to these calls automatically. She should not add `managed-agents-2026-04-01` to them, since both headers together return a 400.